**Migration checklist: taking an on-demand compaction loop from the Claude API to Google Cloud**

This checklist is for an application that already uses on-demand compaction on the Claude API: it sends the `compaction` parameter, receives a signed `compaction` block containing a summary, and places that block first in `messages` in place of the summarized turns.

1. **Confirm the API and status.** On Claude Models on Google Cloud, the feature has Beta status, and the Messages API is the API listed as supporting it. Microsoft Foundry has the same status and API.

2. **Keep the beta header.** `compact-2026-09-04` is the only beta header listed as required. Send it on the request that asks for the summary and on each later request that includes the signed block.

3. **Look up the model.** These 17 models support the feature on Google Cloud:
   - Claude Fable 5.2, 5.1 and 5
   - Claude Mythos 5.2, 5.1 and 5
   - Claude Opus 5.6, 5.5, 5, 4.8, 4.7 and 4.6
   - Claude Sonnet 5.6, 5.5, 5 and 4.6
   - Claude Haiku 5.5

4. **Replace Claude Mythos Preview if the loop depends on it.** The Claude API lists that model for on-demand compaction, but neither Google Cloud offering does. Switching to Microsoft Foundry would not help, because neither Foundry offering lists it either.

5. **Choose the management option on other grounds.** The Anthropic managed and Google managed offerings on Google Cloud support the same models for this beta, and Microsoft Foundry (hosted on Anthropic) matches that list as well. A model that passes step 3 passes it for all three.